HIPAA is one of two data-handling statuses published for Claude Managed Agents, the other being zero data retention (ZDR), and Managed Agents is not eligible for it. The ineligibility covers all Managed Agents sub-features. Webhooks, the beta feature that notifies an HTTPS endpoint of major events, are included. The exception for self-hosted Managed Agents under Legacy ZDR belongs to the ZDR status; the HIPAA status lists no exception.